**Q: I'm fairly new to this. Can I add a whole MCP toolset partway through a Claude API conversation, the same way people add a single tool?**

Yes, provided you send two headers. On the Claude API, a `tool_addition` block in a mid-conversation system message (a system message placed partway through the conversation) can carry a tool's full definition. That beta, announced by Anthropic on September 22, 2026, uses the `inline-tools-2026-09-15` header. For the definition to be an MCP toolset, send the MCP connector's `mcp-client-2026-09-15` header as well. The MCP header is an addition to `inline-tools-2026-09-15`, so both must be present.